**Briefing: Shopify Customer Support by Chatway**

Shopify Customer Support by Chatway is a plugin listed in the Claude marketplace (claude.com/marketplace/plugins). Its purpose is to manage Shopify customer support, live chat and sales inquiries with AI. It works with Chatway conversations and has no direct access to live orders.

*What it does.* The marketplace listing describes work on both the sales side and the service side. For sales, it says the plugin identifies sales opportunities and questions about Shop Pay, discounts and product variants. For service, it says the plugin drafts personalized replies to order, shipping, tracking and refund requests. The listing also claims two functions that span the whole queue, which are prioritizing tickets and uncovering recurring complaints.

*Where it looks.* According to the listing, that prioritizing and complaint finding covers five channels: website live chat, WhatsApp Business, Instagram DMs, Facebook Messenger and email.

*What it contains.* The plugin includes one connector, named Chatway, which connects to `mcp.chatway.app`. Six skills come with it, each aimed at one kind of support task:

- `chatway-ai-reply-assistant`
- `chatway-connect-channels`
- `chatway-customer-context`
- `chatway-real-time-events`
- `chatway-shopify-orders`
- `chatway-shopify-pre-purchase`

Two of the six carry Shopify in their names, one for orders and one for the stage before a purchase. The remaining four deal with replies, channel connections, customer history and real-time events in Chatway. The listing points to https://chatway.app for more information.